The GitHub repository `anthropics/anthropic-sdk-python` belongs to the Anthropic Python SDK, the library that gives Python applications access to the Claude API and is installed with `pip install anthropic`. Its address is https://github.com/anthropics/anthropic-sdk-python. The repository also holds the v1 migration guide, which lists the breaking changes for anyone upgrading from a 0.x release of the SDK.